Halfway through a website redesign, a freelance developer named Aiko picks a different model in the Claude Code CLI. She works through her client's Microsoft Foundry resource, and the next request comes back with `There's an issue with the selected model`. Her first thought is that the model itself is broken.

On Microsoft Foundry, that message can point to a naming mismatch: Claude Code sent a model name, and no deployment in the resource matches it. Deployments are the Claude models created inside a Foundry resource, each under a name given at creation.

Aiko asks the client's administrator which deployment names exist. She can then set or pin her model to one of them. For a Sonnet deployment named `claude-sonnet-5`, in PowerShell:

```powershell
$env:ANTHROPIC_DEFAULT_SONNET_MODEL = "claude-sonnet-5"
```

Alternatively, the administrator can create the deployment that is missing.